**`followup.content`: extracting the closing text after a tool call**

`followup.content` is the content of the second Claude Messages API response in a single-tool, single-turn exchange, where `followup` is the request that delivered the `tool_result`. At this point Claude gives a natural-language answer and `stop_reason` becomes `"end_turn"`. Python SDK code reads it like this:

```python
print(f"stop_reason: {followup.stop_reason}")  # end_turn
final_text = next(block for block in followup.content if block.type == "text")
print(final_text.text)
```

Anthropic's calendar example runs this against `claude-opus-5-6`.